**Q: I saw Claude compare payroll providers in an example. I've got three roofing bids and a couple of insurance quotes. Is it only meant for software purchases?**

It isn't limited to software. Claude's proposal comparison works for any set of competing proposals, including software vendors, insurance quotes and contractor bids. The reason is that Claude reads unstructured documents, extracts what matters for your decision, and turns it into a structured comparison that you can use immediately. For your roofing bids, upload the set, tell Claude what matters to you, and ask for a side-by-side comparison spreadsheet. The same approach applies to the insurance quotes as their own set of competing offers.